**Q: What triggers `mcp_server_name_invalid`? Adding it to our error handler.**

It's the error code on a 400 response from the Claude Messages API when a server name fails validation in the MCP connector (beta). The check applies on Claude Opus 5.6 and Claude Sonnet 5.6, and three things set it off: an empty name, a name that is too long, or a name with an unsupported character.

The API looks beyond your `mcp_servers` definitions. It also checks server names in any `mcp_tool_use` blocks that you send back. These are the content blocks recording Claude's MCP tool calls, and each carries a `server_name` field, so conversation history can cause the error. Log the response's message in your handler, because it gives the limits.